**Which exception a bad `skills` entry raises in Python (Claude Agent SDK)**

When Python code hands the Claude Agent SDK a skill entry that can't work as an exact name, `query()` refuses the list before the Claude Code process starts and explains which rule was broken. The entries come from the `skills` option, which lists the Agent Skills open to Claude. A wildcard suffix, as in `skills=["docs:*"]`, yields the output below. From Python Agent SDK 0.2.129 onward, the first version with this check, the exception type is `ValueError`.

```text
ValueError: Invalid skill name 'docs:*': wildcard-suffix names are not allowed; list each skill by its exact name.
```